**Where MCP's call-now, fetch-later pattern came from**

Issuing a tool call and collecting its output afterward by ID was the goal of the task primitive in the Model Context Protocol (MCP). That primitive, together with its task ID, came from SEP-1686, titled "Tasks", a Standards Track proposal dated 2025-10-20. Tasks shipped as an experimental feature in specification version `2025-11-25`, and SEP-1686 now only documents that history. A developer looking for tasks in the draft specification finds them outside the core protocol, in the extension named `io.modelcontextprotocol/tasks`, covered by SEP-2663. The current specification governs wherever it differs from the proposal.